`generator_prompt`, the example instructions for the generating LLM call in the Claude Cookbook evaluator-optimizer recipe (Python, December 2024), tells the model to complete the task given in `<user input>`. If feedback from previous generations is present, the model is to reflect on it to improve the solution. The answer has two parts: `<thoughts>` for its understanding and improvement plan, and `<response>` for the code implementation.

```text
<thoughts>
[Your understanding of the task and feedback and how you plan to improve]
</thoughts>

<response>
[Your code implementation here]
</response>
```